**Where to put a rule that must hold from the start**

Any rule that has to be in force when a sandboxed command starts should go in the settings file, not in an early config update. An update written before the sandbox is up is kept in the channel and is safe from being overwritten by the starting config, but the moment it gets read varies. If wrapping takes long enough, as with a deny glob over a large tree on Linux, the line may be read during the wrap and become the config used for it, including filesystem rules. The channel is `--control-fd` in the Anthropic Sandbox Runtime (`srt`).